A wealth advisor's assistant generated a starter folder for a new Claude capability, filled in the instructions, and added one document. Several placeholder files she never touched are still there, and she is nervous about removing them.

She should delete them. The skill-creator skill in Anthropic's financial-services repository says that any example files and directories not needed for the skill should be deleted. They come from `init_skill.py`, the initialization script that generates a template for a new skill, which is a package of instructions and resources for Claude. The script creates example files in `scripts/`, `references/`, and `assets/` to demonstrate structure, but the guide notes that most skills won't need all of them. If her skill uses only a document in `references/`, the example files and the unused `scripts/` and `assets/` directories can go.